# Dialogue: surprises with bypass permissions in Claude Code

**Sam:** I put my terminal session in plan mode and Claude edited a file without asking.

**Noor:** Were bypass permissions available in that session?

**Sam:** They were.

**Noor:** That explains it. In an interactive terminal session with bypass permissions available, plan mode lets Claude edit files and run most shell commands with no permission prompt. Your explicit ask rules and the critical-path removal check still apply by default.

**Sam:** Is the VS Code extension the same?

**Noor:** Its chat panel isn't. Wherever Claude Code runs without an interactive terminal, plan mode keeps its blocks. That covers the chat panel, non-interactive runs with `-p`, and Agent SDK sessions. In those places, `--allow-dangerously-skip-permissions` makes `bypassPermissions` selectable later.

**Sam:** In my Linux container I also hit this:

```text
--dangerously-skip-permissions cannot be used with root/sudo privileges for security reasons
```

**Noor:** On Linux and macOS, that message means you started or allowed the mode as root or under `sudo`. Start again as a non-root user. For autonomous work in a container, use the dev container configuration, which runs Claude Code as a non-root user.

**Sam:** I clicked through the bypass warning dialog too fast. Can I read it again?

**Noor:** Open `~/.claude/settings.json` and either remove `skipDangerousModePermissionPrompt` or set it to `false`. If the dialog still doesn't show, check the other settings files where that key can be set.